Successful creation of a batch is no proof that its `max_tokens` values are valid for Claude Sonnet 5.6. Imagine a batch in which some requests ask for 300,000 output tokens, well past the model's 128,000 limit. The Claude API accepts the batch without complaint at creation time. The problem surfaces later, in the results, where every request that exceeded 128,000 comes back as `errored`. Lower those values and spread long output over more requests.